**Contractual commitments (category 1)**

Contractual commitments is the first category of the Eight-Category Launch Review Framework in Anthropic's product-legal plugin. Its key question is "Does this conflict with any customer-facing promise?" The review checks the Terms of Service, SLA (service level agreement) commitments, marketing materials, published documentation and customer contracts, with particular attention to enterprise MSAs (master services agreements) that carry custom terms. The category is auto-skipped when nothing customer-facing changes, as with an internal tool, infrastructure work or a change users cannot see.